A Claude Security GitHub Action scan ignores the Claude Code configuration of the repository it examines. It loads none of the repository's Claude Code settings, hooks, skills or MCP servers. It also loads no `CLAUDE.md` file, not even a managed one. Remote managed settings and policy limits do not reach the scan either.